**Trusting an approval found in Managed Agents session history**

Finding a `user.tool_confirmation` among the results of `events.list()` is not enough for a Claude Managed Agents client to consider a custom tool call approved. Before your application runs the tool on the strength of that history, it has to apply one more test to the confirmation event, and leave the event uncounted if the test fails. The test is whether the event carries a `processed_at`.